GPLv3 section 14 includes a rule about proxies. A program may specify that a proxy can decide which future versions of the GNU General Public License can be used. In that case, the proxy's public statement accepting a version permanently authorizes licensees to choose that version for the program. The anthropics/skills repository reproduces this clause in THIRD_PARTY_NOTICES.md as part of the license covering FFmpeg 7.0.2.